**Get Session on Google Cloud (Anthropic managed)**

Google Cloud (Anthropic managed) serves the beta Get Session endpoint at `claude.googleapis.com`. The Google Cloud project and the workspace ID are both written into the URL path, with the location `global`, ahead of `/invoke/v1/sessions/$SESSION_ID`. Authentication uses a Bearer token printed by `gcloud auth application-default print-access-token`. The response is the requested Managed Agents session.

```bash
curl https://claude.googleapis.com/v1/projects/$ANTHROPIC_GOOGLE_CLOUD_PROJECT/locations/global/workspaces/$ANTHROPIC_GOOGLE_CLOUD_WORKSPACE_ID/invoke/v1/sessions/$SESSION_ID \
    -H 'anthropic-version: 2026-10-21' \
    -H 'anthropic-beta: managed-agents-2026-04-01' \
    -H "Authorization: Bearer $(gcloud auth application-default print-access-token)"
```